**Office JS and openpyxl compared in the comps-analysis skill**

Anthropic's anthropics/financial-services repository includes a comps-analysis skill that tells Claude how to build a comparable company analysis, a spreadsheet comparing peer companies. The skill covers two environments and says the principles are the same in both, with only the API calls translated.

| | Inside Excel (Office Add-in) | Standalone .xlsx file |
|---|---|---|
| Tool | Office JS, used directly | Python with openpyxl |
| Writing a formula | `range.formulas = [["=E7/C7"]]` | `cell.value = "=E7/C7"` |
| What to avoid for a derived value | `range.values` | `cell.value = 0.687` |

On the Excel side, code runs in `Excel.run(async (context) => {...})` and styling goes through `range.format.*`. No separate recalc step is needed there, because Excel handles it natively.

The rule shared by both environments concerns derived values, meaning margins, multiples and statistics. Each one must be an Excel formula that references input cells, never a pre-computed number pasted in. In openpyxl the difference is a single line:

```python
cell.value = "=E7/C7"   # formula string: required
cell.value = 0.687      # computed result: not allowed
```

According to the skill, the spreadsheet model has to update automatically when an input changes. The first line responds to a change in `E7` or `C7`, and the second does not. The skill's phrase for a hardcoded margin is "a silent bug waiting to happen".

Typed-in numbers are permitted only for raw input data such as revenue, EBITDA and share price. Every one of those inputs must carry a cell comment that gives its source, whichever tool wrote the cell.